# Design note: what crosses the boundary in a browser agent

Our agent compares product listings using Claude Opus 5.5 and the browser use tool (`browser_toolset_20260801`) on the Messages API. Our executor, the code that carries out Claude's tool calls, runs the browser. This note records what stays local, what is sent, and what follows from that.

**Local.** The browser session lives in our environment, along with downloads and uploaded files.

**Sent.** Whatever we return in tool results, including screenshots, page text and tab state, is part of the API request content. It falls under the standard retention policy, or under a zero data retention (ZDR) arrangement for an organization that has one. Browser use is eligible for ZDR, with restrictions for Covered Models.

**Cost of what is sent.** Returned content consumes tokens beyond the toolset's definition overhead. Screenshots and zoom images are charged as image input. Accessibility trees, page text, and console or network entries count as text results. If we later add the computer use tool, bash tool, text editor tool or a custom tool, each brings a separate token cost on top.

**Inherited risks.** The computer use tool's general agent limitations hold for browser use as well: latency, vision accuracy and prompt injection. Listing pages are untrusted input, and actions on them can have real effects.

**Practices we adopt.** The computer use tool's guidance applies to browser executors, so we follow it for prompting and for managing screenshot history. We also take over its implementation practices, which are action delays, action validation and logging.